If your copy of Anthropic's zero data retention (ZDR) eligibility list fails its check, fetch the entire file again, but pace the attempts. More than five downloads in a minute by one organization returns a 429 error, and the response to that is a 60-second wait. The check compares the file's size and SHA-256 hash with the `size_bytes` and `sha256` reported for that version. On the Claude API (beta `platform-efs-attestation-2026-11-05`), the Python SDK call takes the version's `id`:

```python
file = client.beta.user_profiles.eligibility_lists.download("elst_011CZkZEw1jJdr7oATSiWoB2")
file.write_to_file("eligibility_list.csv")
```